**How does the plugin-dev advanced example guard against risky shell commands in production?**

It uses a prompt hook. The `enterprise-devops` example, found in the plugin-structure skill of Anthropic's plugin-dev plugin for Claude Code, places a `"type": "prompt"` hook under the `PreToolUse` event with the matcher `"Bash"` and `"timeout": 20`. Its instructions ask for an evaluation of whether the bash command is safe for a production environment. They name three things to check: destructive operations, missing safeguards and potential security issues. They also state that commands should be idempotent and reversible.

```json
{
  "matcher": "Bash",
  "hooks": [
    {
      "type": "prompt",
      "prompt": "Evaluate if this bash command is safe for production environment. Check for destructive operations, missing safeguards, and potential security issues. Commands should be idempotent and reversible.",
      "timeout": 20
    }
  ]
}
```